**Conventional Checks and Claude-Based Review: CodeRabbit's Comparison**

CodeRabbit, a company that automates code review with Anthropic's Claude, drew a contrast between older tools and the model it adopted. The comparison below follows the account in Anthropic's case study on CodeRabbit, which refers to Claude without naming a version.

**Linting and static analysis.** Aravind Putrevu, CodeRabbit's Developer Relations Lead, said teams had been struggling with bottlenecks in manual review, inconsistent quality checks and growing technical debt. Existing automation offered partial relief. In his words, "While basic linting (automated checks for programming style and errors) and static analysis tools helped, they couldn't understand code context or provide nuanced feedback, unlike human reviewers."

**Rule-based systems and basic machine learning.** These were CodeRabbit's own experiments before Claude, prompted by the observation that traditional review tools were falling behind modern development velocity. After trying them, the company realized it needed an AI with a true understanding of code semantics, programming patterns and the intent of the developer.

**Claude.** Putrevu described the difference as one of depth: "Claude demonstrates an exceptional ability to grasp not just syntax, but underlying architectural patterns and implementation nuances." He also said that Claude's contextual explanations accelerate developer learning while proactively identifying security vulnerabilities.

| Approach | CodeRabbit's assessment |
|---|---|
| Linting and static analysis | Helpful, but unable to understand code context |
| Rule-based systems, basic machine learning | Tried first, after which CodeRabbit sought real semantic understanding |
| Claude | Grasps syntax, architectural patterns and implementation nuances |

The case study also describes an effect on people. It says the CodeRabbit platform provides senior developer-level insights, which bridge knowledge gaps between junior and senior developers and make code reviews more educational and accessible.